The Claude Code startup line `Screen reader mode is off: project settings can't turn it on` requires no action from people who don't use a screen reader. It only reports that the project asked for a mode that project settings can't enable. Two changes stop the line from appearing: adding `"axScreenReader": false` to the user settings file, or removing the `axScreenReader` key and the `CLAUDE_AX_SCREEN_READER` variable from the project's settings files.